The Zoom Team Chat API has three prerequisites for OAuth, according to the Team Chat OAuth setup example in the partner-built Zoom plugin (anthropics/knowledge-work-plugins repository). The app must be of type **General App (OAuth)**. Its redirect URL must be the app's own callback URL, where the authorization `code` arrives. It also needs scopes, the permissions the app requests, and the example lists two as typical:

- `chat_message:write`
- `chat_channel:read`